Three questions settle whether a GitHub owner qualifies for Claude Tag Bundle repositories in the beta Claude Tag API (Claude Enterprise organizations only). Is it an organization rather than a personal account? Is the right App installed and not suspended: Claude's GitHub App on github.com, or the host's own GitHub App on a GitHub Enterprise host? Is the claude.ai side done, meaning the github.com organization is connected there or the Enterprise host is set up there? An owner that passes is a connected GitHub organization, and the App reaches what its installation covers.